**Remote Login on macOS hosts for Claude Desktop SSH remote sessions**

Remote Login is how users can reach a macOS host for a Claude Desktop SSH remote session, and it comes with a folder restriction. macOS closes Desktop, Documents, and Downloads to SSH sessions, so projects on such a host should be kept outside those three folders. The restriction is lifted only if the host's administrator gives all remote users full disk access.